**After calling `compactBeforeNextTurn()` in TypeScript I get a 400 caused by my `output_config.format`. Am I supposed to strip structured output by hand and restore it afterward?**

No, the Claude SDK tool runner handles that. On an on-demand compaction request (beta `compact-2026-09-04`), which asks Claude for a conversation summary, the Claude API rejects three output controls: `stop_sequences`, `output_config.format`, and a `tool_choice` of type `any` or `tool`. They would have no effect on a summarization call. The runner drops them from that one request and includes them again on the requests that follow, so your later turns still use your format.

A 400 on the compaction request that comes from one of these fields has a different fix: upgrade to the latest version of your SDK.